# Troubleshooting: a command fails after Claude Code's Bash sandboxing is enabled

**Symptom.** A shell command that Claude ran without trouble before now ends in an error, and the change began when you turned on Bash sandboxing, the Claude Code feature that puts operating system limits on Claude's shell commands.

**First step.** Copy the error message and look it up in the "Troubleshoot Bash sandboxing" page of the Claude Code docs.

**A typical case.** Suppose Claude Code was started in `~/my-app`, and you approved this command in the Manual permission mode:

```
touch ~/notes.txt
```

With sandboxing on, it fails with `Read-only file system` on Linux and WSL2, or `Operation not permitted` on macOS. The approval only decided that the command could run. The sandbox then blocked the write, because your home folder is outside the folders that sandboxed commands can write to by default.

**If the command needs that access.** Bash sandboxing lets you allow the folders, websites, and programs your work requires. The instructions are in "Set up Bash sandboxing".

**If you use Ubuntu.** The Claude Code docs provide an AppArmor profile for Ubuntu. It is on the same "Troubleshoot Bash sandboxing" page as the error lookups.

**What to watch for afterward.** Claude can ask to rerun a failed command outside the sandbox. The Manual permission mode shows you a prompt, and in a terminal its title includes the word **unsandboxed**. Auto mode, `bypassPermissions` mode, or a matching allow rule can approve that request with no prompt. This is one reason Bash sandboxing isn't a security boundary.